A small agency takes on a new client most months, and its technical lead wants each client to get a separate area inside the agency's Anthropic organization as part of an onboarding script.

Workspaces are the resource to script, and the Anthropic Python SDK manages them in beta through `client.beta.organization.workspaces`.

```python
workspaces = client.beta.organization.workspaces
workspaces.list()
workspaces.create(**params)  # params: request fields
workspaces.retrieve(workspace_id)
workspaces.update(workspace_id, **params)
```

She can first see what exists with `list(**params)`, which sends GET /v1/organizations/workspaces and returns `SyncPage[BetaWorkspace]`. A new workspace comes from `create`, a POST to /v1/organizations/workspaces. Later, `retrieve` sends GET /v1/organizations/workspaces/{workspace_id} and `update` sends POST to that ID path. The `create`, `retrieve` and `update` methods each return a single `BetaWorkspace`.